Decode the identity token of a GitHub Actions run and the `iss` (issuer) claim names the service that issued it:

```json
{
  "iss": "https://token.actions.githubusercontent.com"
}
```

That address belongs to the OIDC issuer that GitHub hosts for Actions, and all workflow runs can request signed tokens from it. When you set up Workload Identity Federation so that CI jobs can call the Claude API, you give Anthropic the same address. It goes in the `issuer_url` field of the federation issuer, so the registered value is also `https://token.actions.githubusercontent.com`.